`filter_map` over `result.message.content`, followed by `join`, turns a succeeded Message Batch reply into plain text in the Claude Ruby SDK. The content is a list of blocks. The expression returns `block.text` for each block whose `type` equals the Symbol `:text`, drops the rest, and concatenates what remains.

```ruby
text = result.message.content.filter_map { |block| block.text if block.type == :text }.join
```

`result` is `entry.result` for an entry with type `:succeeded`. Writing `"text"` as a String in the condition would match no block, because types are Symbols in this SDK.